**Q: I want to add a review rule to REVIEW.md in anthropics/anthropic-sdk-typescript. Can I put it anywhere in the file?**

No. REVIEW.md in the anthropic-sdk-typescript GitHub repository holds code review instructions, and a generator writes most of it. The one part the generator does not write is headed "This repository's own rules", and rules for reviewing the repository's hand-written code go there. A change anywhere else in the file belongs in the generator.

Both the generated part and the repository's own part are arranged the same way. One list names things to report as Important, alongside functional bugs, and a second list names things not to report. A new rule goes into whichever of those two lists fits, under "This repository's own rules".